# Design note: supervising a running Claude Code agent team

**Scope.** This note covers the person's role once a Claude Code agent team is at work. Agent teams are experimental and enabled with `CLAUDE_CODE_EXPERIMENTAL_AGENT_TEAMS=1`. The lead is the session that coordinates, and teammates are the independent instances doing the tasks.

**Why supervision is needed.** A team left unattended for too long is more likely to waste effort. The person checks in on progress, redirects approaches that are failing, and synthesizes findings as they come in.

**Watching the task breakdown.** Splitting work and assigning it is the lead's job, and it happens automatically. If the lead produces too few tasks, the person asks for smaller pieces. Giving each teammate 5-6 tasks keeps all of them productive and leaves the lead room to reassign work from a teammate that is stuck.

**Watching the lead.** At times the lead takes up implementation itself when it should be waiting for teammates. A direct instruction addresses this:

```text
Wait for your teammates to complete their tasks before proceeding
```

**Reading the agent panel.** In in-process mode, teammates are shown as rows in a panel below the prompt input, and a missing row needs careful reading. Once the whole panel has been idle for 30 seconds, idle rows hide, though those teammates have not been stopped. A row returns on the teammate's next turn, and messaging the teammate by name brings it back. With more than three teammates idle, the extra rows merge into an `N idle agents` row that opens with Enter.